A father who runs a small sales business has two jobs this month: organizing his daughter's birthday party and building a list of potential customers. He wonders whether a single AI tool is actually used for both home life and work.

Cove, a visual workspace for thinking alongside an AI built on Claude models, is used for both, according to co-founder Stephen Chau. "People come to Cove to collaborate with AI on a variety of personal and work projects," he said in Cove's case study on claude.com. His examples were planning kids' birthday parties, building exercise and meal plans, working on business plans, finding sales prospects and designing home renovations, and he indicated that there are more. The father's two tasks, the party and the prospect list, both appear among the uses Chau named.